**If the bucket key stays live, can Anthropic still read Sealed Safety Data?**

*Scenario: a Claude Platform workspace with customer-owned storage and a customer-managed key. We disable the customer-managed key and leave the bucket's key alone.*

Once the customer-managed key stops working, Anthropic can't decrypt the stored Sealed Safety Data, and the state of the bucket's key makes no difference.

The reason is that this data carries two layers of encryption. Before anything is written to your bucket, Anthropic encrypts the content under the customer-managed key, which is the key from your key management service that you attached to the workspace. Your storage service then encrypts the stored object a second time under the bucket's key. Removing the bucket's layer still leaves content locked under the disabled key.